**Can Claude Tag pull someone into my Slack channel?**

*When I @-mention an outsider, Slack offers to invite them. Can't Claude trigger that same prompt, or add the person for me?*

It can do neither. Claude Tag, which lets you tag Claude in from Slack, has no ability to add people to a channel, and it isn't the one that decides whether a mentioned person gets notified. The prompt you're describing, where Slack offers to invite or notify someone outside the channel, shows up only for messages you type yourself. Messages that Claude posts never bring it up. So if you want a colleague to follow a thread Claude is working in, send the invitation yourself.